An operator who prepares `web_tools.allowed_domains` ahead of a rollout on a self-hosted Claude Managed Agents server may give agents `web_search` and `web_fetch` sooner than planned. The two tools are off by default, but setting any other `web_tools` key, including `web_tools.blocked_domains` or `web_tools.max_content_tokens`, flips that default to on. The switch whose default moves from `false` to `true` in this way is `web_tools.enabled` (`CMA_WEB_TOOLS__ENABLED`).